**Q: As an AWS architect, I want the infrastructure angle. What did Bedrock give LaunchNotes on scaling and uptime?**

LaunchNotes CEO Tyler Davis credited Amazon Bedrock, through which the company uses Claude, on both counts in Anthropic's case study. On scaling, he said: "Bedrock has enabled deeper integrations with our database and search infrastructure allowing us to scale real-time updates more efficiently." On uptime, he said: "Cross-region inference has allowed us to maintain true high availability." Davis also noted that LaunchNotes' teams had been building systems in Amazon Web Services (AWS) for years, and that Bedrock lets them build with the new capabilities with confidence.